An associate at a research boutique has been handed a draft cash flow valuation and asked whether it is ready for her senior analyst. She wants a short list of things to test first.

Anthropic's anthropics/financial-services repository has such a list in its equity-research plugin. Task 3 (Valuation Analysis) of the initiating-coverage skill sets quality checks for a discounted cash flow (DCF) model. The weighted average cost of capital (WACC) must be properly calculated, with its components documented. Terminal value, meaning the value beyond the forecast years, should be under 70% of total enterprise value. Unlevered free cash flow has to be properly calculated from EBIT (earnings before interest and taxes). The bridge from enterprise value to equity value must be correct. The share count must be diluted shares, not basic shares, so a per-share price built on the basic count fails the check.